**Counting dimensions, and adding RBAC groups**

*Experienced with the Usage and Cost Analytics API, new to project grouping. What counts against the five-dimension cap, and can I slice projects by RBAC group in the same call?*

Of the project groupings, only `claude_project_id` counts toward the API's limit of five `group_by` dimensions. Project tag entries such as `tags.claude_project[cost_code]` don't count, although they have a separate cap of up to 5, or 1 with `1h` or `1m` buckets.

RBAC groups can't be combined with this. A request that groups by project or project tag can't also group by `rbac_group_id` or filter with `rbac_group_ids` (`rbac_group_ids[]` in cURL), and trying it returns a `400` error. Project and project tag grouping is in beta under the header `analytics-usage-cost-2026-08-24`.